# Worked example: recovering a `wag` credential after a restore

An operator rolls self-hosted Claude Managed Agents back to an older release that still has workload authorization grants (WAG, beta). Grants let the server get an OAuth access token for each agent from an authorization server. She restores a backup, and she has kept the `wag` credential hosts and authorization server hosts out of the `mcp` lists and `CMA_MCP__ALLOWED_HOSTNAMES`.

Her saved credential records include "Tickets", which the restored vault lacks. A restore can remove a `wag` credential, and sessions then call its MCP server with another credential or none. She works in this order:

**1. Set `agent_identity.wag`** on the old release.

**2. Replace missing or changed credentials** by the usual steps for giving an agent access: declare the MCP server on the agent, have the authorization server allow the agent, add the credential, and check the response.

```bash
curl -sS --fail-with-body "$ANTHROPIC_BASE_URL/v1/vaults/vlt_011CZkZDLs7fYzm3hXhGLUvx/credentials" \
  -H "x-api-key: $ANTHROPIC_API_KEY" \
  -H "anthropic-version: 2026-10-21" \
  -H "anthropic-beta: managed-agents-2026-04-01,self-hosted-2026-12-01" \
  -H "content-type: application/json" \
  -d '{
    "display_name": "Tickets",
    "auth": {
      "type": "wag",
      "mcp_server_url": "https://mcp.example.com/tickets",
      "scope": "tickets:read"
    }
  }'
```

She confirms that `scope` came back and isn't `null`.

**3. Repeat later deletions.** She had deleted a test vault after the backup was taken, so she deletes it again.

**4. Stop access again.** One agent's access had been stopped, so she reruns that procedure, which starts by removing the MCP server's entries and toolsets from the agent and its subagents.

**5. Put the hosts back.** Only now does she return `mcp.example.com` and the authorization server's host to the `mcp` lists, `CMA_MCP__ALLOWED_HOSTNAMES` and any other setting she had cleared them from.